A support lead at a virtual events company receives bug reports that carry short uppercase error labels, and she wants to sort them before they reach engineering. The error reference in the Zoom plugin's troubleshooting guide for the Zoom Video SDK on the web explains four of them.

`INVALID_OPERATION` means a duplicated operation, commonly the same method called twice. `INTERNAL_ERROR` means the service is unavailable, and network issues are the usual cause. `OPERATION_TIMEOUT` means the call timed out, typically on a slow connection. `INSUFFICIENT_PRIVILEGES` means host or manager rights are needed and the user is not authorized.

So reports showing `INTERNAL_ERROR` or `OPERATION_TIMEOUT` point first toward the user's connection, while `INVALID_OPERATION` points toward repeated calls in the app's code.